**One of our Enterprise users is on a Lite seat. Will Claude Code Projects work for her once we turn them on?**

No. On a Claude Enterprise plan, a member needs a seat type other than **Lite** to use Projects, the public beta feature in which Claude runs a stream of related tasks as parallel threads. **Standard** and **Chat** are examples of seat types that qualify.

To move her to another seat type, go to **Organization settings > Members** at claude.ai/admin-settings/members. Standard and Chat seats don't include Claude Code, so on either one she won't have the Code tab. She opens Projects by selecting **Projects** in the sidebar at claude.ai instead.